**Q: Why do I get a 403 when I paste a session ID from another app into the road trip planner's cookie?**

That rejection is deliberate. Anthropic's road trip planner quickstart treats its session cookie as input and checks it on every route, for two reasons: the session ID goes straight into an API path, and the server's Anthropic credentials can read every session in the workspace.

The check is `ownedSession()` in `src/lib/client.ts`, which sets three conditions. The session has to resolve, it has to belong to the planner agent recorded in `claude-lock.json`, and it has to still be live. An ID copied from a different app does not pass this check, so the route answers with a 403.